On `org_security_control_attestation_updated` activities in the Activity Feed of Anthropic's Compliance API, three `action` values describe saving a Security posture attestation. `attested` means that the control had no attestation and one was recorded. `changed` means a new save with another value, and `renewed` means a new save with the same value. One exception applies by date: a `changed` activity whose `created_at` is on or before October 23, 2026 (UTC) can also be a same-value save, in which case `status` equals `previous_status`.